Who reviewed a case, when, how long it took, how confident the review was and whether it was auto-approved are all recorded by Anthropic's Prior Authorization Review Skill. The reviewer is listed as "AI-Assisted Review" next to a `review_date`. Elapsed time is a float, confidence has three levels, and auto-approval is true or false:

```json
    "reviewed_by": "AI-Assisted Review",
    "review_date": "...",
    "turnaround_hours": float,
    "confidence": "HIGH/MEDIUM/LOW",
    "auto_approved": true/false
```

These five fields form the `audit` object inside the skill's decision file, `waypoints/decision.json`.